**Which routes work without a workspace ID on Anthropic-managed Google Cloud**

Two kinds of route do without the Anthropic workspace ID (the `wrkspc_` value) on Claude Models on Google Cloud (Anthropic managed): those that act at the level of the organization, and those that deal with user profiles. The path identifies them. An organization-level route begins with `/v1/organizations/`, while a user profile route lives at `/v1/user_profiles`.